To quiet a noisy alert, a developer at an event ticketing site wrote a one-line CloudTrail rule. It hides every access-denied error where `requestParameters.encryptionContext.associatedData` equals `Y21lay12YWxpZGF0aW9u`. The noise came from Anthropic's expected checks on the site's customer-managed encryption key (CMEK) in AWS KMS, which happen on Claude Platform and Claude Enterprise.

A reviewer should reject that rule. Any caller can set that value, so matching it alone could also hide a denied call from someone other than Anthropic.

The corrected rule keeps the first condition and requires two more. The field `userIdentity.accountId` must equal `915198916910`, and `resources.ARN` must equal the key's ARN, in the form `arn:aws:kms:<REGION>:<AWS_ACCOUNT_ID>:key/<KEY_ID>`. An error is filtered out only when all three values match.